Marta, an engineer reading the Anthropic Python SDK, wants to see how one of its platform clients is implemented. She opens a promising module under `src/anthropic/lib/` and finds nothing there but re-exports.

The CLAUDE.md guide in anthropics/anthropic-sdk-python explains the layout. Most of the SDK is generated from the OpenAPI spec, and the generator writes the platform clients to `src/anthropic/_cloud_clients/`. It writes their tests to `tests/cloud_clients/`. The modules of the same names in `lib/` only re-export those clients, so Marta should read the code in `_cloud_clients/`.

If she later needs to know how a new platform client is structured, the guide says it gets its own package containing two things: a `_client.py` file, and an `__init__.py` that exports only the client classes.